An aquarium-supply shop's assistant lumps every quiet helper agent into one "stopped" bucket. Some of those helpers later pick up follow-up work, while others never do anything again, and staff can't tell which is which.

Claude Managed Agents (beta) separates the two states for session threads, the per-agent threads of a multiagent session. A thread that emits `session.thread_status_idle` is awaiting input. A thread that emits `session.thread_status_terminated` accepts no further input. Both events appear on the primary thread at `/v1/sessions/{session_id}/events/stream`.

Termination doesn't always signal a failure. It can happen because the thread was archived or because it hit an unrecoverable error, and an advisor thread terminates when its consultation ends. The shop's screen should show idle helpers as waiting and terminated ones as closed. Disable the stop button on closed ones, since an interrupt naming a terminated thread returns a 400 error.